**Writing the handler for my own tools**

*First time adding a custom tool to a Claude Managed Agents agent. My handler sees the call and immediately executes the function. Anything wrong with that?*

Add one step before executing: check the call's outcome. In Claude Managed Agents (beta), permission policies, the settings that control which tool calls can run, cover custom tools along with the agent toolset and MCP toolsets. A custom tool is executed by your own application, though, so your handler has to look at each call's outcome and only then run the tool.

The gap is easy to miss, because custom tools default to `always_allow` in the API, meaning that calls run without a check. The other policies, `auto` and `always_ask`, can deny a call or hold it for approval.